# Troubleshooting: changing `files.store` on a Docker Compose stack for self-hosted Claude Managed Agents

These entries concern the Files API, in preview on self-hosted Claude Managed Agents. The `files.store` setting names the file store, where file contents are kept.

**The server uses values from your shell for model calls.** Compose passes `ANTHROPIC_BASE_URL`, `ANTHROPIC_API_KEY`, and `ANTHROPIC_AUTH_TOKEN` from the terminal to the server. Clear them before running Compose commands:

```bash
unset ANTHROPIC_BASE_URL ANTHROPIC_API_KEY ANTHROPIC_AUTH_TOKEN
```

**Your stack has extra Compose files or its own project name.** Put all of the files in `COMPOSE_FILE`, counting `docker-compose.yml` and any `docker-compose.override.yml`, as in `export COMPOSE_FILE=docker-compose.yml:docker-compose.egress.yml`. Export a custom name as `COMPOSE_PROJECT_NAME`.

**You edited `files.store` and haven't restarted.** Every change needs the full sequence. Stop the clients, and confirm from a separate terminal that no session is `running`. Give idle sandboxes time to save their memory store files: the value of `CMA_SANDBOX_MAX_IDLE` plus 1 minute, or 2 minutes when that variable isn't set. Then run these in the Compose terminal:

```bash
docker compose stop sandbox
docker compose up -d --force-recreate cma-server sandbox
```

**You need to know whether the store works.** The server tests it on startup, and `docker compose logs cma-server | grep 'file store'` prints the outcome.

- `the file store works: the server wrote, read and deleted an object` means it is ready.
- `the file store failed its check` means it isn't, and the `error` field on that line names the cause.
- Seeing neither line calls for reading the logs to find out whether the server started.

Kubernetes deployments get the same result from `kubectl -n cma-server logs -l anthropic.com/role=server --tail=-1 | grep 'file store'`.

**You're unsure when clients can return.** Hold them until the store check passes and `docker compose logs sandbox` shows `sessions get their files under /mnt/session`.